A backend developer named Aiko is building a small helper function so that every call her service makes to configure Claude in Slack shares the same address and headers. She wants to know what belongs in it.

For the Claude Tag API, in beta for Claude Enterprise organizations, paths start with `https://api.anthropic.com/v1/organizations/claude_tag`. Requests carry `x-api-key` with the key, `anthropic-version: 2026-10-21`, and `anthropic-beta: experimental-claude-tag-2026-10-21`. A POST request with a JSON body adds `content-type: application/json`. This request, where `CHANNEL_ID` holds the `slch_` ID returned when the channel was set up, shows all four headers:

```bash
curl -X POST \
  "https://api.anthropic.com/v1/organizations/claude_tag/slack_channels/$CHANNEL_ID" \
  -H "content-type: application/json" \
  -H "x-api-key: $ANTHROPIC_API_KEY" \
  -H "anthropic-version: 2026-10-21" \
  -H "anthropic-beta: experimental-claude-tag-2026-10-21" \
  -d '{"settings": {"enabled": false}}'
```

Her helper can attach the key, version and beta headers to every call and add the content type when it sends a body.